**Q: My consent dialog for individual recording has Yes and No buttons. Which Zoom Video SDK web calls go behind them?**

Put `acceptIndividualRecording()` behind Yes and `declineIndividualRecording()` behind No. These are the two ways a participant responds to an individual recording consent request in the Zoom Video SDK for Web. Both are awaited on the recording client, the object returned by `client.getRecordingClient()`. The cloud recording guide in the Zoom plugin, from Anthropic's knowledge-work-plugins repository, shows them like this:

```javascript
// Accept individual recording
await recordingClient.acceptIndividualRecording();

// Decline individual recording
await recordingClient.declineIndividualRecording();
```

The request itself arrives through the `individual-recording-change` event with the state 'Ask', which means the host is asking the user to accept individual recording.